After a quarter of drafting requirements with Claude, a delivery manager at a logistics firm is asked whether the change actually helped. She has no survey data, only a repository. Anthropic's AI-native SDLC playbook measures its Design stage with two numbers that git already holds.

The leading indicator is the elapsed time between the commit of `intent.md` (the originator's write-up of the idea) and the commit of `spec.md` (the requirements and design spec) for the same change. She takes those two git timestamps and compares the gap with the old requirements-plus-design cycle.

The lagging indicator is requirements rework after build starts. She counts the `spec.md` commits dated after the first commit of `plan.md`, the engineer's approved implementation plan, for that same change. The playbook notes that git log gives this count directly.